**Claude 4-series models and tool definitions**

Claude 4-series models that support tool definitions number six. Four are Opus models: `claude-opus-4-8`, `claude-opus-4-7`, `claude-opus-4-6` and `claude-opus-4-5-20251101`. The other two are `claude-sonnet-4-6` and `claude-haiku-4-5-20251001`. Separately, `claude-mythos-preview` is supported too. A tool definition is the `name`, `description` and `input_schema` object passed in the Claude API's `tools` parameter, and the feature is stable.